Centralized Management is the route for replacing a Claude Admin API key that also reads other organizations. Keys that work across all organizations under a parent organization are created and deleted on the API keys page of admin.claude.com (https://admin.claude.com/api-keys), under **Identity and access**. To create one, the parent organization must be enrolled in Centralized Management and include a Claude Enterprise organization. Otherwise, create a key in each organization.